On **Set a monthly spend limit**, a screen of the Linked billing approval page, the customer enters the spend cap for a developer's app. The cap limits what the app can bill the customer's Claude organization each month. The amount field begins empty and takes whole US dollars, such as 200. A customer who doesn't want to enter an amount clicks **Continue without a limit** and then confirms that choice. Linked billing is in beta on the Claude API.